Inserts into a JSON column fail for a small share of rows in a construction-software vendor's loader, which stores the arguments of every tool call from staff Claude Code sessions. The database reports malformed JSON, always on long values.

Those arguments come from the `input` field of `tool_use` blocks returned by the Compliance API local session messages endpoint (Claude Enterprise only). The field is a string holding encoded JSON, not an object. Once it exceeds `tool_use_input_max_bytes`, 10,000 bytes by default, it is cut, gains a suffix, and stops being valid JSON. The block then has `truncated` set to `true`.

Test that flag first, as this Python does, and fetch the cut ones again with a higher cap (`-1` gives the server maximum, about 1 MiB). Check the flag again after the refetch.

```python
import json

if block["type"] == "tool_use" and not block["truncated"]:
    args = json.loads(block["input"])
```